**Code review: reading a tool call from a Claude Haiku 5.5 response in Python**

The submitted code uses the Anthropic Python SDK. Its request to `claude-haiku-5-5` includes a `web_search` tool and does not set `tool_choice`, the parameter that governs how Claude calls tools. The result is handled like this:

```python
block = response.content[0]
print(block.input)
```

*Comment 1: a tool call is not guaranteed.* With tools supplied, the default behavior is `auto`, the same as passing `tool_choice={"type": "auto"}`. Claude then decides for itself whether to use a tool, so a plain text answer has to be handled too.

*Comment 2: index 0 may not hold the call.* Claude Haiku 5.5 may return thinking blocks before the `tool_use` block. Blocks should be selected by type, not by position:

```python
for block in response.content:
    if block.type == "tool_use":
        print(block.name, block.input)
    elif block.type == "text":
        print(block.text)
```

*Comment 3: a quick yes-or-no check.* The Claude Cookbook "Tool choice" notebook tells the two outcomes apart under `auto` by taking `response.content[-1]` and testing its type. It treats `"text"` as an answer given with no tool and `"tool_use"` as a request to use one.

*Comment 4: what the block contains.* The SDK represents a tool call as a `ToolUseBlock` with five fields. The `id` begins with the prefix `toolu_`, and `caller` has a value such as `DirectCaller(type='direct')`. The arguments for the tool are in `input`, for example `{'topic': 'Miami Grand Prix 2026 race winner'}`. The `name` field identifies the tool, and `type` is `'tool_use'`.